An operations dashboard for a research assistant shows Claude Managed Agents sessions, but it displays only some of them. The developer calls `GET /v1/sessions` (the Sessions API, in beta) once over raw HTTP and renders whatever arrives.

List endpoints in the Claude API are paginated: each response holds a single page of results in a `data` array. Many of them use cursors, which are opaque values that mark a position in the list. The `limit` query parameter caps the items per page. The response field `next_page` holds the cursor for the following page, and that value goes into the `page` query parameter of the next request:

```
GET /v1/sessions?limit=20
GET /v1/sessions?limit=20&page=<next_page value>
```

The dashboard should append each `data` array and repeat the call until `next_page` is `null`, which signals that no results remain.